**Q: For the post-interview meeting, we should talk the candidate through first and give scores at the end, right? I think that's what Anthropic's job-post-builder skill recommends.**

The order is the reverse. The Debrief Guide, the last section of the interview guide recommended by the job-post-builder skill in Anthropic's small-business plugin, has each interviewer share their scores before discussion begins. The stated aim is to avoid anchoring, in which early opinions pull other people's scores toward them.

Two more instructions shape the meeting. Debrief time should focus on the competencies where scores diverged, and any disqualifying signals should be identified separately from the candidate's overall score.